A newsletter tool might rewrite Claude's analysis of a fetched article and blend it with the editor's own paragraphs before readers see it. Because the Claude API's output has been modified, the team should consult its legal team to work out how citations are shown. A reading app that passes the same analysis along untouched has a simpler rule: include citations to the original source. Both cases concern the citations of the web fetch tool, which are off until `"citations": {"enabled": true}` is set.